**`issuer_url` is my own server's address, right?**

*That's what I put in the single sign-on settings for self-hosted Claude Managed Agents.*

No, it must be identical to the `iss` claim in the tokens your identity provider issues. The identifier you registered for the server goes in `audiences`, the list of values that a token's `aud` claim can carry:

```yaml
auth:
  issuers:
    - name: okta
      issuer_url: https://login.example.com/oauth2/default
      audiences: [api://cma-server]
```

A full entry also has a `roles` list mapping groups to roles, omitted here.

While you correct the URL, be careful with `name`. It labels the issuer in log lines, and the server also stores it as part of each resource's creator. Leave it unchanged once people have created resources.